`list()`, `retrieveMetadata(fileId)`, `delete(fileId)` and `download(fileId)` are the four management methods that the Claude API TypeScript SDK (`@anthropic-ai/sdk`) exposes on `client.files`. They operate on files uploaded through the Files API, which lets Messages API requests reference a file by `file_id` instead of sending it again. `list()` enumerates the files, `retrieveMetadata` reads the details of one, `delete` removes one, and `download` fetches its content. All four are called without a beta header on SDK 0.119.0 or later. The Files API is unavailable on Amazon Bedrock and Google Vertex AI.